Before writing any application code, Grace, a systems administrator, wants to try labeling one Claude project straight from her terminal to confirm that her key and project ID work.

A curl call to Update Project Tags, the Claude Admin API endpoint in beta for eligible Claude Enterprise organizations, does this:

```bash
curl https://api.anthropic.com/v1/organizations/apps/projects/$CLAUDE_PROJECT_ID/tags \
    -H 'Content-Type: application/json' \
    -H 'anthropic-version: 2026-10-21' \
    -H 'anthropic-beta: ce-project-tags-2026-10-09' \
    -H "Authorization: Bearer $ANTHROPIC_API_KEY" \
    -d '{
          "tags": {
            "foo": "x"
          }
        }'
```

She sets `CLAUDE_PROJECT_ID` to the project's ID and `ANTHROPIC_API_KEY` to an organization-level Admin API key with the `write:project_tags` scope. She replaces `foo` with one of her organization's tag keys, spelled exactly and in the same case, and `x` with the value she wants. The `anthropic-beta` line must stay, because a request without it returns `404`.